Consider a support agent that should carry its notes about a project into later sessions. The Claude Managed Agents beta has persistent storage for this purpose, and it comes with versions, redaction and preconditions. On self-hosted sandboxes, which execute tools in your own infrastructure or VPC, a local copy is synced by the SDK worker. The feature is the memory store, and a session gets one through a resource of type `memory_store`.